The command-development skill in the plugin-dev plugin recommends four documentation habits for Claude Code slash commands: add comments that explain complex logic, show usage examples in comments, list requirements and dependencies, and version commands by noting breaking changes. Its example places an HTML comment with Usage, Requires and Example lines directly below the YAML frontmatter:

```markdown
---
description: Deploy application to environment
argument-hint: [environment] [version]
---

<!--
Usage: /deploy [staging|production] [version]
Requires: AWS credentials configured
Example: /deploy staging v1.2.3
-->

Deploy application to $1 environment using version $2...
```